**`citation_key`: deduplicating Claude API citations**

In the Claude Cookbook's Python citation visualizer, `citation_key` identifies a unique citation. It joins the document title and the whitespace-normalized cited text with a colon: `f"{doc_title}:{cited_text}"`. The key is looked up in `citations_dict`, which maps keys to reference numbers. A new key receives the next number; a key seen before gets its existing number back, so one passage from one document is numbered only once.

```python
citation_key = f"{doc_title}:{cited_text}"
if citation_key not in citations_dict:
    citations_dict[citation_key] = citation_counter
    citation_counter += 1
citation_num = citations_dict[citation_key]
text += f" [{citation_num}]"
```

`doc_title` comes from `citation.document_title`.